**My colleague and I take turns on one PC under the same operating system login. I uploaded a skill to the Claude add-in with a template in it. Is that skill tied to me?**

No, it is tied to the device profile. Claude for M365 puts skills in a browser database called `claude-local-skills`. It holds the skills a user uploaded, including any templates bundled with them, and skills Claude drafted that the user saved locally. Because the database is scoped to the device profile and not to the individual user, anyone who reaches the same store shares those skills, and that can include your colleague. This applies only where people share a single operating system account, so separate accounts keep the skills apart.